# Decision Guide: Choosing the Right Caveat in a Binder Gauntlet Dossier

The Binder Gauntlet skill in Anthropic's life-sciences repository keeps its caveat wording in `binder-gauntlet/references/honest-limits.md`. The wording covers binding evidence, developability and scope for de novo miniprotein binders, and Claude is told to reproduce it in the design dossier verbatim or nearly so. These questions match common situations to the language that fits.

**Was a consensus rule used to select the designs?**
If so, say that the rule is now part of the objective for the final set and has stopped being an independent check. This caveat is conditional, and it applies only when the rule drove selection.

**Did a predictor place the binder on the target differently from the design?**
Report the check as failed. A confident prediction in a pose other than the designed one fails however high the confidence is.

**Does a reader want pass/fail developability grades?**
Present the values against reference proteins, for orientation only. The file states that de novo miniproteins have no validated computational developability gauntlet.

**Could antibody thresholds fill that gap?**
They cannot, according to the file. Antibody flag sets such as TAP and clinical-stage assay panels are "calibrated on IgGs and do not transfer", IgGs being a class of antibody.

**Is someone asking for pharmacokinetics (PK) from the sequence?**
Limit the answer to the format note. The file's wording is: "Pharmacokinetics is determined mainly by size and format at this scale, not by sequence; no PK is predicted here beyond the format note."